**Web fetch tool changes in September 2026**

The web fetch tool changed in two consecutive releases of the Anthropic TypeScript SDK, five days apart. On 2026-09-15, release 0.126.0 extended the tool with `url_sources`. The earlier change, in release 0.125.0 on 2026-09-10, concerned failures: the error codes of `web_fetch` gained one whose name refers to oversized content, `content_too_large`.